**There's a `chart.png` sitting next to my Rust binary. What's the shortest path to getting Claude to look at it?**

Read the file into bytes, then wrap those bytes in an image block. With the Anthropic Rust SDK (beta), that takes `tokio::fs::read` and `ImageBlockParam::from_bytes`:

```rust
let chart = tokio::fs::read("chart.png").await?;
let question = MessageParam::user([
    ImageBlockParam::from_bytes(chart, Base64ImageSourceMediaType::Png).into(),
    ContentBlockParam::text("What trend does this chart show?"),
]);
```

The second argument, `Base64ImageSourceMediaType::Png`, states the image's format. The `.into()` call lets the image block sit in the array passed to `MessageParam::user([...])`. To send it, put the message in your request with `.messages([question])` on `MessageCreateParams::builder()` and call `client.messages().create(params).await?`.